**Getting more than 10,000 bytes of a tool call or result**

By default, tool inputs and results in a Claude Enterprise local session transcript stop at 10,000 bytes. The most the Compliance API returns is roughly 1 MiB per string, requested with `-1`. Asking for a larger number just yields that maximum, while `0` is rejected with a 400. Ordinary `text` blocks have the same roughly 1 MiB ceiling permanently and are flagged `"truncated": true` on reaching it. The adjustable caps are two parameters on the local session messages endpoint:

```
GET /v1/compliance/apps/sessions/local/{session_id}/messages?tool_use_input_max_bytes=-1&tool_result_max_bytes=-1
```